**Q: What settings can an individual MCP tool have in the Claude API, and what are the defaults?**

There are two booleans. The MCP connector (beta, Messages API) reads them from the `mcp_toolset` entry that configures a remote Model Context Protocol server's tools. You can put them in `default_config`, which covers all tools, or in `configs`, which is keyed by tool name.

`enabled` decides whether the tool is on, and it defaults to `true`. `defer_loading` defaults to `false`. Setting it to `true` holds the tool's description back, so the model isn't sent it initially. Deferred loading is used with the tool search tool, which searches across large tool sets. This toolset defers every tool on a server:

```json
{
  "type": "mcp_toolset",
  "mcp_server_name": "google-calendar-mcp",
  "default_config": {
    "defer_loading": true
  }
}
```